**Thirty seconds, five minutes, at once: timing rules for Keycloak and Claude Managed Agents**

Several rules for a Keycloak realm that accepts workload authorization grants from a self-hosted Claude Managed Agents deployment concern time. They are collected here.

*Less than 30 seconds* is the allowed difference between Keycloak's clock and the clocks on the deployment's servers. The symptom of a larger gap can be an `answer` of `invalid_client` or `invalid_grant` on a tool call that is supposed to succeed. Clocks are a possible cause of those answers and worth checking.

*Five more minutes* is how long an already issued token can keep working after an agent is shut out. The administrator stops an agent by disabling the Keycloak users that the deployment's operator names, all of them. Tokens from before that moment can outlast it, unless the MCP server introspects the token on each use.

*At once* is the deadline for a new key set. Keycloak holds the deployment's key set twice, in the **JWT Authorization Grant** identity provider and in the deployment's client, and both copies are replaced without delay. The job ends with a click on **Save** in the client's **Settings** tab. Without that click, a removed key can remain usable.

*Before an upgrade* is when the operator should contact the administrator. Two values in a grant must match the realm's configuration. The `sub` is the **User ID** in each user's identity provider link, and `platform` is the claim that a client profile limits to `managed_agents`. A new value for either makes grants fail, and they keep failing until the links or the profile are brought up to date.